`inference_data_privacy`, the block that attaches external storage to a workspace in the Anthropic Terraform provider, can be set or read only when `efs-2026-10-01` is listed in `betas`. The value can go on the resource, on the data source or in the provider block. Without it, the API refuses a write with "'inference_data_privacy' is not a valid field.", and a read leaves the block out. Adding the value to the resource's `betas` later produces a plan that shows `inference_data_privacy` as known after apply, and the apply then reads it.